The `anthropic-version` header belongs on every request to the Claude Enterprise Analytics API, which reports organization-wide engagement, adoption, and cost data for Claude Enterprise organizations. The header names the API version that the request uses. The rule has no exception by endpoint: engagement and adoption calls need it, and so do cost and usage calls.